**Memory version endpoints on Amazon Bedrock: a side-by-side comparison**

The beta Claude API for Amazon Bedrock offers three operations for the memory versions held in a memory store. A developer can list them, retrieve one, or redact one. All three operations share the base path `/anthropic/v1/memory_stores/{memory_store_id}/memory_versions`, where `{memory_store_id}` stands for the identifier of the store.

| Operation | Method | What follows the base path | Path parameters |
|---|---|---|---|
| List Memory Versions | GET | nothing | `memory_store_id` |
| Retrieve a Memory Version | GET | `/{memory_version_id}` | `memory_store_id`, `memory_version_id` |
| Redact a Memory Version | POST | `/{memory_version_id}/redact` | `memory_store_id`, `memory_version_id` |

Written out in full, the requests are these:

```
GET  /anthropic/v1/memory_stores/{memory_store_id}/memory_versions
GET  /anthropic/v1/memory_stores/{memory_store_id}/memory_versions/{memory_version_id}
POST /anthropic/v1/memory_stores/{memory_store_id}/memory_versions/{memory_version_id}/redact
```

Each path extends the one above it. Listing uses the base path unchanged, so the store's identifier is the only path parameter it takes. Retrieval appends `{memory_version_id}`, the identifier of a single version, and keeps the GET method. Redaction starts from the retrieval path, adds the segment `redact` at the end, and changes the method to POST.

Two of the three operations therefore use GET and one uses POST. A different split appears in the path parameters: listing takes one, while retrieval and redaction each take two, because both address one particular memory version inside one particular store.